# Troubleshooting: 404 or 400 from List Connector RBAC Roles

**Symptom.** A request to `GET /v1/organizations/connectors/{connector_id}/rbac_roles`, the Claude Connectors API endpoint that lists each RBAC Role's grant for a Connector, fails with `404` or `400`.

**Check the beta header first.** The endpoint requires `anthropic-beta: ce-connectors-2026-09-16` on each request. Omitting it produces a `404` identical to the one for a nonexistent endpoint, so a missing header can look like a wrong URL.

**Check the organization type.** The Connectors API is a beta limited to Claude Enterprise organizations. Claude Platform (Claude Console) organizations cannot use it, and neither can organizations with HIPAA readiness enabled.

**Check `organization_id`.** This optional query parameter exists for keys with the `read:compliance_org_data` or `read:org_audit` scope that were created for all of a parent organization's linked organizations. It points such a key at a child organization instead of the organization where the key was created. The value is the child's UUID or its `org_`-prefixed ID. The status code narrows down what went wrong:

| Status | Cause |
|---|---|
| 400 | The value is neither a UUID nor an `org_`-prefixed ID. |
| 404 | The organization is not a child of the key's parent. |
| 404 | The Connectors API is not available in that organization. |
| 404 | The key may read only its own organization and passed a different one. |

The last row applies to every key other than the parent-wide keys described above: such a key may send `organization_id` only with its own organization's ID. The opposite mistake is leaving the parameter out. A key that has no organization of its own must include `organization_id` in every request.